**Question:** I've always written `web_search_20250305` for Claude's web search tool. That's the only version there is, right?

**Answer:** No, the beta Messages API (POST `/v1/messages`) has three web search versions: `web_search_20250305`, `web_search_20260209` and `web_search_20260318`. All three share `name: "web_search"`, which is how the model calls the tool and how it appears in `tool_use` blocks. Only the `type` field tells the versions apart.

```json
{"type": "web_search_20260209", "name": "web_search"}
```

To move to another version, replace the `type` string and keep the name unchanged. One difference between them is the optional `response_inclusion` field, which `web_search_20260318` accepts and the two earlier versions do not.